**What is Anthropic's basic pitch for using Claude in sales?**

Anthropic's "Claude for sales" solutions page carries the headline "More pipeline, less prep work." Its argument is that Claude takes on the tedious work behind every deal, which leaves sales teams more time to spend with customers. Anthropic names a benefit for each of two roles. Sales reps, it says, get time back every week for customers and for closing deals. Managers get a forecast they can defend. These are Anthropic's own claims about the product.